**I refreshed my Google credentials and Claude Code still says `Google Cloud authentication failed`. I juggle several GCP projects, so maybe it's pointed at the wrong one? How can I tell? We use Claude Models on Google Cloud (Anthropic managed).**

Run `/status` at the Claude Code prompt and read two lines.

The `GCP project` line should name your project. When it names a different project, or the line isn't there at all, set `ANTHROPIC_GOOGLE_CLOUD_PROJECT` to your Google Cloud project ID.

The `Workspace ID` line should show your workspace ID, the value that starts with `wrkspc_`. If some other ID appears, set `ANTHROPIC_GOOGLE_CLOUD_WORKSPACE_ID` to the right one.

Restart Claude Code after either change. If both lines are already correct, move on to the account's IAM role and to whether the `claude.googleapis.com` service is enabled on the project.